**Q: I'm scripting our organization setup on the Claude API and already have an Admin API key. I figured I could use that key to attach a workspace to one of our service accounts. That works, right?**

No, an Admin API key is not accepted for this call. The operation you want is Add Workspace To Service Account, listed in the Claude API's beta reference, and it requires an OAuth access token that carries the `org:admin` scope. The request is a POST, with the service account's ID in the path:

```
POST /v1/organizations/service_accounts/{service_account_id}/workspaces
```

To get a suitable token for your script, run `ant auth login --scope org:admin` or use a workload identity federation rule.